**The project conversation in Claude Code Projects**

The project conversation is where you give Claude work in a project. It accepts tasks one at a time or several at once, along with updates and loose thoughts as they occur to you. Claude routes each message, and threads, the parallel sessions that Claude starts for tasks, carry out the work and report back. Projects are in public beta on Pro, Max, Ultra, Team, and Enterprise plans.